Lucía's team runs Claude Code work in the cloud with `claude --cloud`, and she wants one environment to be used by default. She committed the ID of the team's self-hosted environment, which starts with `ccpool_`, to the repository's `.claude/settings.json`, but it wasn't picked up.

She had the right key. `remote.defaultEnvironmentId` picks the default cloud environment for `claude --cloud`, and the key can go in any settings file: user, project, local or managed.

The exception concerns the value. A self-hosted `ccpool_` ID is read only from user settings (`~/.claude/settings.json`), managed settings (what the organization deploys) and the `--settings` flag. Project and local files don't count for such an ID. Lucía can move it to her user file, pass it with `--settings`, or ask an administrator to deploy it.